**A "Reconnect your account" prompt shown too early**

An app that displays a reconnect prompt whenever a customer's access token is refused often asks for more than Claude Platform linked billing (beta) requires. Trying the newest access token, or refreshing the OAuth tokens, comes first. The prompt is warranted if the refresh answers `invalid_grant`, if no refresh token is stored for that customer, or if their profile reads **Unlinked**. This order applies to the Claude API's 401 `authentication_error` on requests that use a customer's access token.